Suppose someone types "Create a PowerPoint presentation about Q3 results" into Claude and mentions no skill at all. As long as "Code execution and file creation" is enabled, Claude picks up the PowerPoint skill on its own. Relevant requests for Excel spreadsheets, Word documents, or PDFs are handled the same way, with skills for creating and manipulating spreadsheets, creating professional Word documents, and creating and processing PDFs. These are the built-in skills that Anthropic provides to every Claude user.